`Net Ordinary Income`, meaning income minus expenses, is the QuickBooks figure that the tax-season-organizer skill in Anthropic's small-business plugin uses as the basis for its tax calculation in quarterly mode. The skill captures it, together with `Total Income` and `Total Expenses`, from a Profit & Loss report covering January 1 through the last day of the most recently completed quarter. If QuickBooks returns several income or expense categories, they are summed to reach one bottom-line net profit figure.